Writing a response is only half of what has to happen before a workspace switches buckets or drops its bucket: the case must also close. Suppose your reviewers create a response file today and an admin removes the workspace's bucket while the case is still open. Anthropic might then not read that file. The items to clear first are the workspace's open Safety Cases, and the rule covers customer-owned storage (a bucket in your own cloud account) in the Enterprise Frontier Safeguards (EFS) beta.